Not attached, In use, Unavailable and Deleted are the four states of a Claude customer-managed encryption key (CMEK).

- **Not attached** becomes **In use** when you attach the key, and that move is one-way.
- **In use** means Claude reads and writes your data.
- **Unavailable** means requests fail. Disabling the key or removing Anthropic's access leads here within 1 hour. Re-enabling the key or restoring access returns it to In use.
- **Deleted** means Anthropic can't recover your data. Deleting the key leads here from either In use or Unavailable.